**Every build says "automated update"**

A book publisher's pipeline stamps the same fixed sentence on each upload of its style-guide plugin, and three editors' runs use one key. After a failure, nothing distinguishes one run's work from another's.

In the Plugins API on Claude Platform, give each build its own `release_notes` value. Ownership normally comes from `created_by`, which must be an `api_actor` with your key's `api_key_id`. When several runs share the key, or you do not know that ID, you also compare the version's `release_notes` with what you uploaded, and that comparison needs a distinct value per build.

After a failed Create a version request, read the notes on the candidate versions. When you are checking a plugin, read the version that its `latest_version_id` names. A `null` value counts as not yours.